A logistics company is building a dispatch assistant and wants Claude to call tool servers that run inside its own network. The team has read about MCP tunnels on Claude Platform and asks whether it can simply switch them on.

It can't yet do so without asking. MCP tunnels on Claude Platform are in research preview, and trying them requires requesting access at https://claude.com/form/mcp-tunnels.

The team should also check which product it is working in before copying a runbook. Claude Enterprise has its own procedures for tracking MCP tunnel expiry dates, for responding to a compromised tunnel, and for removing a tunnel. If a sister division uses tunnels through Claude Enterprise, it follows those Enterprise steps, while the dispatch team follows the Claude Platform steps for its own deployment.